**Q: I keep seeing `toFile(...)` in Claude upload snippets, but they all cut off the top of the file. Is it a separate package? What does the whole thing look like?**

`toFile` is a named export of `@anthropic-ai/sdk`, imported alongside the default `Anthropic` client. The only other import is `fs`, which opens the file as a read stream. Here is a full Claude Files API upload in TypeScript:

```typescript
import Anthropic, { toFile } from "@anthropic-ai/sdk";
import fs from "fs";

const client = new Anthropic();

const uploaded = await client.files.upload({
  file: await toFile(fs.createReadStream("report.pdf"), undefined, {
    type: "application/pdf",
  }),
});
```

Note the two `await`s, one for `toFile` and one for the upload. This form needs SDK 0.119.0 or later and sends no beta header.